In a real estate appraisal firm's weekly CSV export, the "conversations" column is blank for every newer Claude project, and some of those rows lack a title as well. The Python exporter was written for classic projects.

Rows from `/v1/organizations/analytics/projects`, the Claude Enterprise Analytics API endpoint for the new projects experience, differ from rows of the classic project usage endpoint. The `project_id` starts with `chan_` instead of `claude_proj_`, and `distinct_session_count` replaces `distinct_conversation_count`. Each row adds `project_status`, which is `active` or `archived`, and `null` for a deleted project. `project_name` is `null` for a private project, a deleted project, or a project with no name.

The exporter can branch on the prefix:

```python
if row["project_id"].startswith("chan_"):
    sessions = row["distinct_session_count"]
    status = row["project_status"]   # None if deleted
    title = row["project_name"] or row["project_id"]
else:
    conversations = row["distinct_conversation_count"]
```